Once a vendor has moved on to newer technologies and stopped issuing patches or updates for a legacy system, vulnerabilities in that system multiply, and malicious actors can potentially get in through each one left unpatched. Older systems are also often missing the monitoring and security controls that come by default with modern architectures. This account of legacy security risk is Anthropic's, given in The Code Modernization Playbook as part of the trend it calls rising technical debt and security risks.